A bid closes in an hour, and the lead estimator cannot review the drafted model in time but wants a number anyway. The rfq-to-quote skill in the Claude for Manufacturing plugin allows an override of Gate 3, the stop where the internal estimating model is normally confirmed or corrected. The override must be explicit: the estimator says to quote on the unconfirmed model. A general request to keep going, made before the model was on screen, is only generic continuation. With an explicit override, the quote proceeds, the internal sheet records the override and who gave it, and every hour it produced is labelled as resting on an unconfirmed model. An override also does not turn a path A line, built from text alone, into a firm quote.